# How to Switch On Four Claude Platform Features: Header, Tool Type, Query Parameter or Request Field

Four June 2026 additions to the Claude Platform each used a different switch.

**Send a beta header for MCP tunnels.** On June 22, 2026, the management API for MCP tunnels, a research preview, moved from `/v1/organizations/tunnels` on the Admin API to `/v1/tunnels` on the Claude API. The new surface used the `workspace:manage_tunnels` WIF scope and this header:

```
anthropic-beta: mcp-tunnels-2026-06-22
```

The previous surface stayed available during a migration window.

**Change the tool type for code execution.** On June 18, 2026, the Python, TypeScript, Go, Java, Ruby, PHP, and C# SDKs added support for `code_execution_20260120`. This version of the code execution tool added REPL state persistence and was the minimum version for programmatic tool calling. It needed no beta header, only this field on the tool:

```json
"type": "code_execution_20260120"
```

It was available on Claude Fable 5, Claude Mythos 5, Claude Opus 4.5 and newer, and Claude Sonnet 4.5 and newer.

**Add a query parameter for text previews.** From June 30, 2026, a Claude Managed Agents client that added `event_deltas[]` to `GET /v1/sessions/{session_id}/events/stream` received `event_start` and `event_delta` events. These previewed an agent message's text during generation, ahead of the complete `agent.message` event.

**Set a request field for one-session overrides.** Also from June 30, 2026, a request creating a Claude Managed Agents session could pass `agent` with this field:

```json
"type": "agent_with_overrides"
```

That form replaced the model, system prompt, tools, MCP servers, or skills for the single session and did not modify the agent.